**Automating a desktop program, and beta messages on cloud clients**

Owen works at a logistics firm where clerks retype orders into an old desktop application. His recorded click macros break whenever a window moves, and he wants to test whether Claude could operate the computer instead.

The feature to investigate is computer use. The Anthropic Python SDK added it as a beta, named `computer-use-2024-10-22`, in version 0.37.0 (2024-10-22). A project pinned at 0.36.0 predates it.

His firm also has teams that reach Claude through Amazon Bedrock and Google Vertex, each of which has its own client in the SDK. The same 0.37.0 release added the messages beta to both the Bedrock client and the Vertex client. For Owen's experiment and for those teams' access to beta messages, 0.37.0 is the starting version.